**Onboarding memo: fixes that need another person or a token**

Some MCP tunnel repairs in Claude Enterprise can't be finished from a terminal alone. This memo sorts four of them by what you need to arrange. They apply to research preview tunnels only on release 3.0.0 or later.

**An Owner.** This means an Owner or Primary Owner of the organization. After you route an authorization server through the tunnel, set the Tunnel OAuth configuration with an Owner. The route's tunnel hostname goes in **Token endpoint** and in any **Registration endpoint**. Tell members that they must reconnect. During a sign-in, the proxy's log should record the token request arriving and the authorization server's answer.

**A URL that works for members.** When sign-in sends browsers to a tunnel address that won't load, get a sign-in URL that those browsers can reach. Pick the method by which Claude finds the OAuth endpoints and use it. In a Tunnel OAuth configuration, that URL is the value of **Authorization endpoint**.

**A new token, sometimes.** Renewal of a server certificate can ask for setup to run first. Find out who created the certificate authority (CA). A CA that the setup component created calls for setup with a new token. A CA that your team created calls for another setup run, and no token is needed. Run the renewal again afterward, and expect it to skip if setup issued a new certificate.

**Your Anthropic account team.** Contact them when cosign, while verifying a release, prints anything besides `tuf refresh failed` or `no signatures found`. Do the same when `no signatures found` persists after you have checked the cosign version, the address and the digest. Don't install or run that chart or image.